A grader needs actual responses to score, so the test inputs have to be turned into full prompts and run first. Take the question "What's 2+2?": combined with the template, it reads "Please answer the user's question: What's 2+2?", and that text goes to Claude, which might reply "2 + 2 = 4". The same merge-and-send operation happens for every question in the eval dataset. This is the third step of a prompt evaluation workflow, named Feed Through Claude.